**Is there a size cap when moving a Claude Design project into Claude? Mine holds years of assets.**

Yes. A project in standalone Claude Design (claude.ai/design) with more than about 4000 files or 1 GB is too large to move. Download a copy first so you keep whatever you remove, delete the files you don't need, and start the move again.

A separate obstacle is reaching a limit on artifacts in Claude, since a moved project becomes an artifact. Deleting artifacts you no longer need may make room, though everything in a deleted artifact is lost. Once you've cleared space, restart the move.